Jamal finished a response brief in a consumer protection case and wants it off the clinic's list of things still due. He also wonders whether the record of it disappears.

He uses the complete mode of the /deadlines skill in the legal-clinic plugin (anthropics/claude-for-legal):

```
/deadlines --complete [id]
```

This mode sets `status: completed` and sets `completed_date` to today. The skill instructs Claude to confirm with the student that the actual work is done and has been filed or submitted, so a brief that is merely drafted and sitting on Jamal's laptop is not yet a completed deadline. After completion, the entry drops out of active reports. It is not deleted: it stays in deadlines.yaml, the clinic's deadline ledger.